Eval-Driven Agent Development is a hands-on workshop kept in the `eval-driven-agent-development` folder of Anthropic's cwc-workshops GitHub repository, which collects materials from Anthropic-run Code with Claude workshops. Participants build an eval, meaning a set of test tasks plus graders that score the output, for a Claude Managed Agent that generates slide decks. They then iterate the agent against that eval and see what it reveals. The workshop materials are not maintained, and contributions are not accepted.